**JSON deltas while streaming in Ruby: which event, which fields?**

In the Anthropic Ruby SDK, match on `Anthropic::Streaming::InputJsonEvent`. The `MessageStream` returned by `client.messages.stream` yields it whenever the API returns a JSON `content_block_delta` event. It includes the delta (the newly arrived fragment) in `event.partial_json` and the JSON accumulated so far in `event.snapshot`:

```ruby
stream.each do |event|
  case event
  when Anthropic::Streaming::InputJsonEvent
    event.partial_json  # ' there"'
    event.snapshot      # '{"message": "Hello, there"'
  end
end
```

Notice that the example snapshot has no closing brace: it reflects only what has arrived up to that event. Text deltas come through a different class, `Anthropic::Streaming::TextEvent`, whose delta field is `event.text`.